An operations manager at a logistics company is about to invite a carrier's dispatcher into a Slack channel as a guest. The channel's instructions for Claude were written for staff, and he assumes the dispatcher will never learn what they say because they live in admin settings.

That assumption doesn't hold in Claude Tag. Under the **Channel only** value of **How should Claude work in channels with guests**, which takes effect on the **New** Claude Tag version, instructions set on the workspace or the organization drop away while a guest is present. The channel's own instructions remain, along with the instructions in any bundle attached directly to the channel. Claude follows them in replies that guests can read and respond to.

The manager should reread both sets before sending the invite and treat them as visible to everyone in the channel, guests included.